**Claude Tag channel sessions and `forceRemoteSettingsRefresh`**

Claude Tag channel sessions fail to start on a Claude Code self-hosted runner that has `forceRemoteSettingsRefresh` set. The key blocks a session whose fetch of server-managed settings fails, and Anthropic's API refuses these sessions' request for those settings. In an environment that an Owner routes Claude Tag channels to, omit the key. Put the rules for those sessions in the runner image's `managed-settings.json`, which they still read. Other sessions that need the key should run in a separate environment. Self-hosted environments are available in public beta on Team and Enterprise plans.